**When should a dispatch log get condensed?**

A towing company's dispatch assistant stays in one conversation for a whole twelve-hour shift, with replies streamed to the dispatcher's screen. Its developer runs a timer that condenses the history every hour, whether the hour was quiet or frantic.

Compaction in the Claude API is the feature to evaluate in place of that timer. It can be triggered in more than one way, and its setup includes a trigger config, so the developer should compare all the triggers before picking one. Streaming is no obstacle, since Compaction can be combined with it.

Two conditions apply. Compaction has a set of supported models, and the dispatch assistant's model must be among them. It also uses beta headers, which the requests need to carry. The Compaction documentation on platform.claude.com gives the triggers, the models and the header values.